A developer at a small logistics firm hears the same request every week: dispatchers want to type plain questions into their company's Zoom chat and get useful answers, without memorizing commands. She wants a starting point for building such an assistant.

The Zoom plugin in Anthropic's knowledge-work-plugins GitHub repository, found under `partner-built/zoom-plugin`, includes a use case for this job. It is titled "AI-Powered Team Chat Bot with LLM Integration" and lives at `skills/general/use-cases/team-chat-llm-bot.md`. The use case describes a Zoom Team Chat bot that relies on a large language model (LLM), either Claude or GPT, for natural language understanding. The bot can also be chained with other Zoom skills, so a dispatcher's chat message can lead to a step handled by another skill, such as creating a meeting through zoom-rest-api.